A log entry for a failed Claude API call is most useful when it records the kind of error, its description, and an identifier for the request. All three come from the JSON error body, which has the form `{"type": "error", "error": {"type": ..., "message": ...}, "request_id": ...}`. The kind and description are `error.type` and `error.message`, both always present. The identifier, a value like `req_011CSHoEeqs5C35K2UUqR7Fy` that eases tracking and debugging, is the `request_id` field.